**Q: We had an outage mid-month and some of our tracking is shaky. Is there a place for that in a metrics-review report?**

There is. The review defined by the metrics-review skill in Anthropic's Product Management plugin ends with a part called Context and Caveats, and both of your issues belong in it. Shaky tracking falls under known data quality issues. The outage counts as an event that affects comparability, a category whose listed examples are outages, holidays and launches. Context and Caveats has a third item as well: metrics that should be tracked but are not yet. Mention the outage early, since the skill also tells Claude to ask about known events while gathering data.